Pub quiz hosts use a Go app in which Claude banters on a big screen and fetches team scores from a database. The developer wants the banter to appear as it's written, and dreads gluing fragments into messages, spotting score requests and executing them by hand.

The Claude API Go SDK has a streaming tool runner, in beta, for this pairing of live output and tools. `client.Beta.Messages.NewToolRunnerStreaming` assembles each message and executes the tool calls in it, leaving the app to display events. Below, `tools` is a `[]anthropic.BetaTool` holding the score lookup, `params` is a `BetaMessageNewParams`, and `ctx` is a context.

```go
runner := client.Beta.Messages.NewToolRunnerStreaming(tools, anthropic.BetaToolRunnerParams{BetaMessageNewParams: params, MaxIterations: 5})
for events, err := range runner.AllStreaming(ctx) {
    if err != nil { log.Fatal(err) }
    for event, err := range events {
        if err != nil { log.Fatal(err) }
        fmt.Print(event.Delta.Text)
    }
}
```

The printed field is empty unless the event is a text delta.